Projects built on the Zoom Meeting SDK, or on SDK-based products, take a key and a secret from the SDK app credentials in Zoom Marketplace. So says the environment variables hub of the Zoom plugin for Claude, a file in the partner-built folder of anthropics/knowledge-work-plugins that normalizes common `.env` names. The names it gives this pair are `ZOOM_SDK_KEY` and `ZOOM_SDK_SECRET`.